**Is old thinking dropped from context in multi-turn chats on Claude Haiku 5.5?**

*I've always understood that only the most recent turn's thinking counts as input. Yet my long conversations seem heavier since migrating from Claude Haiku 4.5.*

What you remember describes Claude Haiku 4.5, which holds on to the latest turn's thinking blocks only. Claude Haiku 5.5 behaves differently: thinking blocks from earlier turns remain in context, and they add to your input tokens. Plan for this even if your requests don't set `thinking`, because adaptive thinking is on for Claude Haiku 5.5 unless you disable it.

If you want the older blocks gone, use the feature called thinking block clearing, which removes them from context.